**My shell already exports `ANTHROPIC_API_KEY` for other work. Is that a problem when I run Compose commands to replace the self-hosted Claude Managed Agents server API key?**

Yes. Compose passes that value, along with `ANTHROPIC_BASE_URL` and `ANTHROPIC_AUTH_TOKEN`, to your server, which then uses them for model calls. Clear all three in that terminal:

```bash
unset ANTHROPIC_BASE_URL ANTHROPIC_API_KEY ANTHROPIC_AUTH_TOKEN
```

If your stack uses extra Compose files, list every file in `COMPOSE_FILE`, including `docker-compose.yml` and any `docker-compose.override.yml`. For example:

```bash
export COMPOSE_FILE=docker-compose.yml:docker-compose.egress.yml
```

A stack with a custom project name also needs that name exported as `COMPOSE_PROJECT_NAME`.